**When a client and an event type share no delivery mode**

An MCP server advertises delivery modes separately for each event type, and no mode is mandatory, so a client can meet an event type whose modes it cannot use. A client SDK following the non-normative guidance in SEP-3415, the Events extension proposal created 2026-10-05 and now Final, only considers modes that are both in the advertised `delivery` list and configured on the client. Webhook ranks highest among them, push second and poll last. An empty overlap produces the error `NoCompatibleDeliveryMode`.